Anyone who has written a custom classifier for Claude Approvals can check its answers before merging it, provided that its `outputs` key uses `criteria` or `ordinal` types. The tool for that check is the same Claude Code command that evaluates `/code-review` on past pull requests: `/eval-builder`, available in public beta. Code review is therefore only one of its targets. At the Claude Code prompt, the classifier test takes the form `/eval-builder classifier` followed by the classifier's name.